Interpreters at a trade fair use a terminology helper that must answer while a speaker is still talking. It runs on Claude Opus 5 through the first-party Claude API, and the developer is pricing out quicker responses.

Fast mode is the feature, and its terms depend on the model:

| Model | Price | Beta flag |
|---|---|---|
| Claude Opus 5 | $10 / $50 | `fast-mode-2026-02-01` in Messages API requests |
| Claude Opus 5.5 | $8 / $40 | none |

On Claude Opus 5, fast mode is a research preview on the first-party API. Staying on that model means adding the beta to each Messages API request. Moving to Claude Opus 5.5 lowers the fast mode price and removes the flag. Going further to Claude Opus 5.6 is not a safe assumption, because it has no fast mode unless the Fast Mode docs page lists it.